**How to Install SourceKit-LSP for the swift-lsp Claude Code Plugin**

The swift-lsp plugin gives Claude Code code intelligence for Swift projects by way of SourceKit-LSP, the Swift language server. Getting that server onto a computer means installing Swift, because SourceKit-LSP ships with the Swift toolchain. The steps depend on the operating system.

**Step 1 on macOS: install Xcode or Swift.** Mac users can take either of two routes. The first is to install Xcode from the App Store. The second is to install Swift from the command line:

```bash
brew install swift
```

These are alternatives, so one of them is enough.

**Step 1 on Linux: download Swift.** Linux users get Swift from swift.org. Visit the download page at https://www.swift.org/download/, download Swift, and install it.

**Step 2 on both systems: expect the command in your PATH.** The PATH is the set of directories in which the shell looks for commands. After the installation, the language server should be found there under the name `sourcekit-lsp`. The command name is written in lowercase, while the server's own name is written SourceKit-LSP.

The plugin's instructions describe no separate download for the language server on either platform. On macOS and on Linux alike, installing the Swift toolchain is the step that provides SourceKit-LSP.